**Q: We use Claude Platform on AWS. I was going to note the IPs that OpenTelemetry spans arrive from and allowlist them on our collector. Good enough?**

Don't rely on that. On Claude Platform on AWS, the source IP addresses of span deliveries can change, so an allowlist built from today's addresses could later block valid deliveries.

Authenticate with a request header instead. A telemetry destination, the record that tells the API where to send spans, holds request headers alongside its endpoint URL. Put your endpoint's credential in one of them and have the endpoint check it, for example:

```python
headers={"authorization": "Bearer YOUR_OBSERVABILITY_API_KEY"}
```

That line is the `headers` argument of `client.organization.telemetry_destinations.create` in the Anthropic Python SDK.